A Bundle credential added with the Claude Tag API (beta, for Claude Enterprise organizations) has two matching conditions, `allowed_hosts` and `path_prefixes`, and Claude's request has to satisfy both. The HTTP method is unrestricted, but the request must be HTTPS on port 443. One exception remains even after a match on paper: requests that domain entries don't cover get no credential, although the API accepts their hosts. In an environment that Anthropic hosts, requests to GitHub and requests from Claude's fetch tool fall into that group.